`user-profiles-search-2026-08-30` is the beta header to send when you check a customer's link status in Claude Platform OAuth linked billing (beta). It goes in `anthropic-beta` on a call to `GET /v1/user_profiles/{id}`, where the path holds the customer's user profile ID and the `oauth_app_id` query parameter holds your app's client ID. Authenticate as the app's operator service account. Because the Anthropic SDK doesn't send `oauth_app_id`, make the call over HTTP. Here `ANTHROPIC_AUTH_TOKEN` holds the account's token; set it only where cURL runs.

```bash
curl "https://api.anthropic.com/v1/user_profiles/uprof_01HV9Z?oauth_app_id=clid_01ABcDeFgHiJkLmNoPqRsTuV" \
  -H "authorization: Bearer $ANTHROPIC_AUTH_TOKEN" \
  -H "anthropic-version: 2026-10-21" \
  -H "anthropic-beta: user-profiles-search-2026-08-30"
```